**Q: I've used Anthropic API keys before. For redacting a memory version on Amazon Bedrock, where does the request go and how do I authenticate?**

Anthropic's example for the beta Redact a Memory Version endpoint uses AWS credentials rather than an Anthropic key. The request goes to the regional host `https://bedrock.$AWS_REGION.amazonaws.com` and is signed with AWS SigV4 for the `bedrock` service. Three credentials are involved: an AWS access key ID, a secret access key, and a session token that travels in the `x-amz-security-token` header. In curl, the authentication options are:

```bash
--aws-sigv4 "aws:amz:$AWS_REGION:bedrock" \
--user "$AWS_ACCESS_KEY_ID:$AWS_SECRET_ACCESS_KEY" \
-H "x-amz-security-token: $AWS_SESSION_TOKEN"
```

The same `$AWS_REGION` value appears in both the hostname and the `--aws-sigv4` string.